**What a listing tells you about each service account**

Three timestamps come paired with three actor IDs on the service account shown in the Claude API's example listing: `created_at` with `created_by_actor_id`, `updated_at` with `updated_by_actor_id`, and `archived_at` with `archived_by_actor_id`. Five more fields complete the object, namely `id`, `name`, `description`, `organization_role` and `type`. These eleven fields make up the item in the example 200 response of the beta List Service Accounts endpoint, `GET /v1/organizations/service_accounts`.